At an outdoor gear retailer, a developer checks Claude's ticket labels by reading them next to a column of correct answers. The comparison can move into the classifier. An evaluation version takes the test case's true label as a second argument and reports whether the prediction matched, along with token usage for calculating cost.

In Python with Claude Haiku 5.5 on the Claude API, with the prompt and tag extraction abbreviated:

```python
def classify_support_request(ticket_contents, actual_intent):
    ...  # build classification_prompt from ticket_contents
    message = client.messages.create(
        model="claude-haiku-5-5",
        max_tokens=2048,
        output_config={"effort": "low"},
        messages=[{"role": "user", "content": classification_prompt}],
    )
    usage = message.usage
    if message.stop_reason == "refusal":
        return "", "", False, usage
    ...  # extract summary and intent from the response text
    correct = actual_intent.strip() == intent.strip()
    return summary, intent, correct, usage
```

Both labels are stripped of surrounding whitespace and then tested for equality. Each call returns four values: `summary`, `intent`, `correct` and `usage`.